Halfway through building a server that connects Claude to her nonprofit's donor tool, Ingrid hits detailed questions: how sign-in should flow, how to word the descriptions of each action, and how to harden the result. She wants to know whether her plugin covers such depth.

Each skill in Anthropic's `mcp-server-dev` plugin ships reference files for the parts that do not fit in its main instructions. Taken across the three skills, `build-mcp-server`, `build-mcp-app` and `build-mcpb`, those files cover five topics:

- auth flows (DCR/CIMD)
- tool-description writing
- widget templates
- manifest schemas
- security hardening

Ingrid's three questions map to auth flows, tool-description writing and security hardening. If her MCP server later needs interactive elements in chat or a manifest, the widget templates and manifest schemas are among the reference files too.